**Chat Channels and Chat Channels (Account-level): two paths for one Zoom channel**

Chat Channels and Chat Channels (Account-level) are two tags, or endpoint groups, of the Zoom Team Chat API, and each has its own path for a single channel. Both support GET, PATCH and DELETE, as listed in the Zoom plugin's Team Chat reference in anthropics/knowledge-work-plugins.

Chat Channels:

```
GET    /chat/channels/{channelId}   getUserLevelChannel
PATCH  /chat/channels/{channelId}   updateUserLevelChannel
DELETE /chat/channels/{channelId}   deleteUserLevelChannel
```

Chat Channels (Account-level):

```
GET    /chat/users/{userId}/channels/{channelId}   getChannel
PATCH  /chat/users/{userId}/channels/{channelId}   updateChannel
DELETE /chat/users/{userId}/channels/{channelId}   deleteChannel
```